**Separating a skill's metadata from its body**

An agent with Agent Skills support needs two things from each skill it discovers: metadata and markdown body content. A pair of `---` lines marks the boundary. The first sits at the very start of the file, and the YAML between it and the next one supplies `name` and `description`, which are required, plus whatever optional fields are present. The text that follows the closing `---` is trimmed and becomes the body. That YAML block is the frontmatter, and pulling it out of `SKILL.md` is known as frontmatter extraction.